`scripts/install.sh` in Anthropic's `anthropics/commerce-agents` repository installs the `shopping_agent_sdk` package, the shopping agent's Claude Agent SDK runtime, along with its dependencies. The `claude-agent-sdk` dependency bundles the CLI that it starts. For credentials, the package accepts either an `ANTHROPIC_API_KEY` or a Claude Code installation that is already authenticated. Which platform is used depends on the CLI's environment, and `docs/deployment.md` covers other platforms.

```bash
scripts/install.sh
```